A 200-pixel icon is too small to represent a Linked billing (beta) app, and a 3 MB file is too large: the accepted range is a square PNG or JPEG measuring 256 to 2,048 pixels per side, capped at 2 MB. A valid upload saves right away and takes the place of the app's initials, which customers see otherwise. The product's homepage, by contrast, needs a click on **Save changes** on the app's **Appearance** tab in the Claude Console.